# Worked Rewrite: Shaping Replies for a Home Network Helpdesk Agent

A helpdesk agent on the Claude API talks customers through router problems over several turns. Its replies open with a long account of possible causes, and the step to try arrives at the end.

**Before**

```text
Help the customer fix their connection.
```

**After**

```text
Reply with the next step first, then one sentence on what to look for.

Example:
Unplug the router for a moment and plug it back in.
The internet light should turn solid once it reconnects.
```

The rewrite defines an output shape, a stated form for the answer, and illustrates it. A shape, ideally with an example, keeps Claude from narrating its way toward the answer, which trims output tokens.

Order matters as well. The customer acts on the step, so the step leads and the first tokens are useful at once.

At the close of a case, the agent files a resolution record. That output suits the tightest shape available to an agent: a tool the model calls to hand in its final answer, with the tool's schema serving as the output.

**Validation.** Two risks call for an eval, a scored set of test cases.

- The shape may cut something the task needs, such as a caution before a factory reset. Score for missing content.
- Shorter replies change what the customer reads, so the rest of the conversation may go differently. A customer given less explanation might need an extra turn. Fixed, prewritten user turns would hide this, so use an eval in which the user turns respond to the agent's replies.